A tool implemented in Java often returns an ordinary object, such as a `Weather` instance with a `temperature` field, and Claude needs to see that result. With the beta message types of the Anthropic Java SDK, the object can be handed over directly. The result builder records which tool call it answers by taking `toolUseBlock.id()`, and it accepts the object through `BetaToolResultBlockParam.Builder.contentAsJson(Object)`.

```java
static class Weather {
    public String temperature;
    public Weather(String temperature) { this.temperature = temperature; }
}

// toolUseBlock is the BetaToolUseBlock being answered
BetaToolResultBlockParam result = BetaToolResultBlockParam.builder()
    .toolUseId(toolUseBlock.id())
    .contentAsJson(new Weather("37C"))
    .build();

BetaContentBlockParam block = BetaContentBlockParam.ofToolResult(result);
```